Some trials draw on existing records, such as a person's medical chart or diagnostic results from regular care, to screen participants or gather trial data. A protocol for such a trial identifies which information comes from reviewing existing data. Applicable rules should also be followed: those of the Health Insurance Portability and Accountability Act (HIPAA), other relevant federal or state laws, and local institutional requirements. This instruction is part of Section 8.2, Safety and Other Assessments, in the protocol template bundled with the clinical-trial-protocol skill in Anthropic's anthropics/healthcare repository.